**Prompts above 200k tokens to Claude Sonnet 4.5 stopped working around May 2026. Was there any warning, and how do I get long context back?**

There was a month's notice. On March 30, 2026, Anthropic announced that the 1M token context window beta for Claude Sonnet 4.5 and Claude Sonnet 4 would retire on April 30, 2026. After that date the `context-1m-2025-08-07` beta header would have no effect on those two models, and any request exceeding the standard 200k-token context window would return an error, which matches your failures. The advice was to migrate to Claude Sonnet 4.6 or Claude Opus 4.6. Both supported the full 1M token context window at standard pricing, and neither required a beta header for it.